A zip archive of 12 MB that expands to 40 MB is too large to upload as a custom Skill to the Claude API, even though the archive itself is small. Compression does not help, since the size is counted uncompressed and summed over the entire bundle of instructions, scripts and resources. The rule being broken is the total upload size requirement for custom Agent Skills: under 30 MB.